`joinSession` is the call with which a Zoom Video SDK Flutter app joins a session. When the join fails or stalls, the Flutter troubleshooting guide in the Zoom plugin for Claude lists three checks. The first is to validate how the JWT (JSON Web Token) is generated and when it expires. The second is to ensure that `sessionName` and the join config fields are valid. The third is to verify that SDK initialization completed before `joinSession` was called.